**Skipping a week of writing file-search helpers**

On the task board of a firmware team sits a ticket: implement shell, read, write, edit and search tools for the build-fixing agent. The agent runs on Claude Managed Agents in a self-hosted environment, in beta on the Claude API and Claude Platform on AWS (header `managed-agents-2026-04-01`).

The SDKs ship these implementations. One function takes an `AgentToolContext`, the execution context that defines the working directory and path policy, and returns six standard tools: `bash`, `read`, `write`, `edit`, `glob` and `grep`.

| Language | Call |
| --- | --- |
| Python | `beta_agent_toolset_20260401(env)` |
| TypeScript | `betaAgentToolset20260401(ctx)` |
| Go | `agenttoolset.BetaAgentToolset20260401(env)` |

The result serves as the tool list for the session tool runner, which runs one session's tool calls. `EnvironmentWorker` uses the standard toolset by default. The context's path confinement covers the file tools and does not constrain `bash`.